The platform team of a game studio writes a handover checklist for the on-call rotation. Their internal build tools reach claude.ai through a Claude Enterprise MCP tunnel on Kubernetes, and "looks fine" is too vague a criterion for a night shift.

A healthy connection has three observable signs. Every gateway pod reports `2/2` in the `READY` column. The log of the tunnel client, the `tunnel-client` container, has `relay authenticated` lines that name the team's routes. The same log contains no `at capacity` line. These commands show all three:

```bash
kubectl -n mcp-tunnel get pods -l app.kubernetes.io/component=gateway
kubectl -n mcp-tunnel logs -l app.kubernetes.io/component=gateway -c tunnel-client --prefix --tail=-1 |
  grep -E "relay authenticated|at capacity"
```

Any difference, such as a missing route name or an `at capacity` message, means that the engineer has a case to troubleshoot before moving on.